**Q: Why did the audit flag a model change on our report generator as "needs an eval before applying" when the repo already has an eval?**

Check what that eval exercises. In Claude API cost optimization, an eval validates only the traffic class (distinct workload) it covers. If yours tests the support chat path, it validates nothing about the nightly report generator.

Model choice is a tradeoff lever, one that exchanges intelligence for cost, as do budgets, effort, and multi-model architectures. On a path no eval covers, such levers get the same mark they would in a project with no eval. Supply an outcome check for the report generator to unblock them. Free wins like prompt caching can still be proposed there.